When a business's staff want a win-back, a seasonal or acquisition push, or a pre-arrival, presale or last-call send drafted, the merchant agent in Claude Commerce Agents has a skill for that work. The same skill handles picking audiences and placements by intent, splitting budget among campaigns, and reviewing results along with attribution caveats. Listing copy and questions about overall performance fall outside it. That skill is named `marketing-campaigns`, defined in `merchant-agent/skills/marketing-campaigns/SKILL.md` of anthropics/commerce-agents, and the campaigns and ads it drafts are staged, meaning held until a person approves them.